**Design note: recording file uploads made through Google Cloud (Anthropic managed)**

Our service uploads documents with Claude's beta Upload File method and keeps a local record of each one. On Google Cloud (Anthropic managed), the `/v1/files` path comes at the end of a longer URL that holds the project and the workspace ID. The bearer token is an access token printed by gcloud, and the request is a `POST` with a `multipart/form-data` body.

```bash
curl https://claude.googleapis.com/v1/projects/$ANTHROPIC_GOOGLE_CLOUD_PROJECT/locations/global/workspaces/$ANTHROPIC_GOOGLE_CLOUD_WORKSPACE_ID/invoke/v1/files \
    -H 'Content-Type: multipart/form-data' \
    -H 'anthropic-version: 2026-10-21' \
    -H "Authorization: Bearer $(gcloud auth application-default print-access-token)" \
    -F 'file=@/path/to/file'
```

Upload File answers with a `BetaFileMetadata` object, which describes the stored file. Anthropic's example of a 200 response is the model for our record:

```json
{
  "id": "file_011CNha8iCJcU1wXNR6q4V8w",
  "created_at": "2025-04-15T18:37:24.100435Z",
  "filename": "document.pdf",
  "mime_type": "application/pdf",
  "size_bytes": 102400,
  "type": "file",
  "downloadable": false,
  "expires_at": "2025-05-15T18:37:24.100435Z",
  "scope": {
    "id": "id",
    "type": "session"
  }
}
```

Nine top-level fields appear in that example, and we store each of them. The parser must keep two pairs of names apart, because `id` and `type` occur both at the top level and inside `scope`. The outer `type` is `"file"`, while the `type` within `scope` is `"session"` in this example. We therefore name the nested columns `scope_id` and `scope_type` in our own table.

The example PDF, `document.pdf`, comes back with the `mime_type` `application/pdf` and with `downloadable` set to `false`. Our record copies these values from each response rather than assuming that they match the example.